The executive thesis in S&P Global's earnings-preview-single skill is the short argument on page 1 of the earnings preview. Claude is told to keep it to 2-3 short paragraphs at most, with bullet points. One or two sentences say what to expect from the print, meaning the upcoming earnings release. Then 4-6 bullets cover the report's own EPS estimate versus consensus, guidance expectations, key metrics to watch, what would move the stock, and key debates. The skill asks for a direct and opinionated tone.